**Q: I saw Zocks Advisor Intelligence in the Claude marketplace. Can I just upload my own meeting transcripts and use it that way?**

No. Zocks Advisor Intelligence is a Claude marketplace plugin that gives financial advisors seven skills, and its listing says they are built exclusively on Zocks' structured meeting intelligence. Every one of those skills requires the Zocks MCP connection and refuses to run when that connection is missing. Uploading transcripts does not work as a replacement, and neither does attaching a different connector. With the Zocks connection in place, the skills cover behavioral profiles and relationship temperature, attrition-risk ranking, a held-away asset pipeline, client journey dossiers, annual review packs, next-best-action analysis and a two-horizon tax opportunity scan.